**How to route a Docker Compose MCP tunnel through a forward proxy without TLS interception**

These steps apply to an MCP tunnel in Claude Enterprise that is deployed with Docker Compose, on a network whose HTTP forward proxy passes TLS through without intercepting it. In that case the work has three parts: set the forward proxy's address, configure the forward proxy, and continue the deployment.

**1. Check the network first.** For a new install, deal with the forward proxy before you start the Docker Compose setup. Confirm that the forward proxy allows the stack's connections to Anthropic and that other outbound connections, such as image pulls, have a path. If your organization has an IP allowlist, add the forward proxy's egress address to it.

**2. Set the address.** If this install's `docker-compose.yaml` and `.env` files aren't written yet, skip this step for now. Otherwise, add `HTTPS_PROXY` to two services in `docker-compose.yaml`. The `tunnel-client` service already has an `environment` key, so put the line under it. The `setup` service needs a new `environment` key. Only the relevant lines are shown here:

```yaml
services:
  tunnel-client:
    environment:
      HTTPS_PROXY: http://proxy.example.corp:3128
  setup:
    environment:
      HTTPS_PROXY: http://proxy.example.corp:3128
```

If you deleted `setup` in order to use your own server certificate, edit `tunnel-client` alone.

The variable is named `HTTPS_PROXY`, but its value begins with `http://`. Do not set `HTTP_PROXY`. There is no need for `NO_PROXY`, since connections to Anthropic are the only ones sent through the forward proxy.

**3. Finish.** Configure the forward proxy itself, then continue the deployment.